Only confirmed findings are applied to a translated file in Step 3 of the Claude Code Migration Kit, and a fix agent that cannot resolve one flags it. Findings come from a pair of agents working in isolated contexts, who start from the assumption that the file is wrong, make no edits, and back each claim with a rulebook rule or a source line. Disagreements go to a third agent whose default verdict is not-confirmed. The translation kickoff prompt (04) calls the pair adversarial reviewers.